A code review tool asks Claude for refactor plans, and its author has been writing "please keep this under about 64,000 tokens" into the prompt. He would prefer a request setting that gives the model an actual running count.

A task budget does that. This Claude Platform beta feature gives Claude an advisory token allowance for the whole agentic loop, including thinking, tool calls, tool results and output. Setting one takes two steps: put `task_budget` inside `output_config`, and include the beta header `task-budgets-2026-03-13`. With the Anthropic Python SDK:

```python
client = anthropic.Anthropic()

with client.beta.messages.stream(
    model="claude-opus-5-6",
    max_tokens=128000,
    output_config={
        "effort": "high",
        "task_budget": {"type": "tokens", "total": 64000},
    },
    messages=[
        {"role": "user", "content": "Review the codebase and propose a refactor plan."}
    ],
    betas=["task-budgets-2026-03-13"],
) as stream:
    response = stream.get_final_message()

print(response.usage)
```

The call goes through `client.beta.messages.stream`, and `get_final_message()` returns the completed response.